For custom video to appear as the "camera" in a Zoom meeting, the Zoom plugin's Windows Meeting SDK example registers the video source before joining. It creates a `ZoomSDKVideoSource` (its implementation of `IZoomSDKVideoSource`) from a file, sets it as the external video source, and then calls `Join`. Registration goes through an `IZoomSDKVideoSourceHelper`, obtained from `GetRawdataVideoSourceHelper()`.

```cpp
ZoomSDKVideoSource* videoSource = new ZoomSDKVideoSource("my_video.mp4");
IZoomSDKVideoSourceHelper* videoSourceHelper = GetRawdataVideoSourceHelper();
videoSourceHelper->setExternalVideoSource(videoSource);
meetingService->Join(joinParam);
```